# Worked example: porting a Bedrock call from PHP to Rust

A team has a PHP script that greets Claude Opus 5.5 through Claude in Amazon Bedrock, using the `bedrock-mantle` Messages API endpoint in `us-east-1`. They want the same request in a Rust service.

The PHP original imports `Anthropic\Bedrock\MantleClient` and uses named arguments:

```php
use Anthropic\Bedrock\MantleClient;

$client = new MantleClient(awsRegion: 'us-east-1');

$message = $client->messages->create(
    model: 'anthropic.claude-opus-5-5',
    maxTokens: 1024,
    messages: [
        ['role' => 'user', 'content' => 'Hello, Claude'],
    ],
);

echo array_find($message->content, fn ($block) => $block->type === 'text')->text;
```

The Rust port draws its client from `anthropic::platforms::bedrock_mantle`, and the request lines belong in an async function that can return errors:

```rust
use anthropic::{
    platforms::bedrock_mantle,
    types::messages::{MessageCreateParams, MessageParam},
};

let client = bedrock_mantle::ClientBuilder::from_env()
    .region("us-east-1")
    .build()?;

let question = MessageParam::user("Hello, Claude");
let params = MessageCreateParams::new("anthropic.claude-opus-5-5", [question], 1024);
let message = client.messages().create(params).await?;
println!("{}", message.text());
```

Three things changed. The `awsRegion:` argument became a `.region()` builder call. The named `model`, `messages` and `maxTokens` arguments turned into positional ones, in that order. Searching `content` for a text block gave way to `message.text()`.

The model string carried over untouched, because the `anthropic.` provider prefix belongs to the endpoint's IDs and not to either SDK.

Access is also unaffected by language. Claude Opus 5.5 is supported on `bedrock-mantle` without being listed as open, as are Claude Opus 5 (`anthropic.claude-opus-5`), Claude Sonnet 5.5 (`anthropic.claude-sonnet-5-5`) and Claude Haiku 5.5 (`anthropic.claude-haiku-5-5`). If the Rust service runs in a different AWS account, the team should read the criteria on the Amazon Bedrock model access screen of the AWS console.